The `app_privilege_token` join parameter of the Zoom Meeting SDK carries an OAuth app privilege token, which can replace a request to the host for raw streaming permission. For streaming, the OAuth app requests `Meeting_token:read:admin:live_streaming` (admin) or `Meeting_token:read:live_streaming` (user) and then calls this REST endpoint:

```
GET /meetings/{meetingId}/jointoken/live_streaming
```

The token is handed to the SDK in that parameter, as the Zoom plugin's Windows raw video capture guide describes.